**Filling in a placeholder row**

A music label's release planner shows which text documents were added to each album's Claude project. One document was deleted before the planner ever read it, leaving a row with only an ID. The developer wants to fill in what can still be known.

The Claude Compliance API's metadata endpoint no longer helps, because it returns 404 `No project document found with the provided id.` for a deleted text project document (`claude_proj_doc_...`). The remaining route is the document's `claude_project_document_uploaded` activity record in the Activity Feed, the API's record of events.

That record shows who uploaded the document, when it was uploaded, and which project it went to. It does not include the document's name. The planner can fill the uploader, time and project columns from the activity, and needs a fallback label, such as the ID, for the title column.